Chat, Cowork, and Claude Code all have security settings that a Claude Enterprise organization can review in one place. The people able to carry out that review are the organization's Owners and any members they choose. Anthropic provides the review through Security Center, which is generally available on Claude Enterprise and is opened from Organization settings on the web.